A genealogy service is writing a review checklist for the times an engineer hand-registers a fresh Claude model on the servers behind its family-tree research agent. The author asks which fields a reviewer must look at.

On a self-hosted Claude Managed Agents server, two settings in a model entry matter for a model newer than the server's release:

- **`effort_default`:** Set it in any model entry that you add. Without it, the model can inherit an earlier model's default effort level.
- **`system_message_supported`:** Check it before turning on `system.message` events. Those events are off by default for a newer model under every `inference.provider` value: `anthropic`, `bedrock`, `vertex`, `foundry` and `gateway`.

The checklist's last line covers deployment: after any of these settings changes, the servers must be restarted.